**Configuring the agent that routes**

Farah, who builds internal tools for an architecture firm, has two specialist agents for expenses and needs a third to decide which one handles each submission. In the Claude Agent SDK for Python, that third agent is an orchestrator. It delegates to subagents through the `Agent` tool, so `"Agent"` is listed in `allowed_tools` alongside its MCP tools.

```python
triage_options = ClaudeAgentOptions(
    model=CLAUDE_MODEL,
    system_prompt="Route each expense to the appropriate subagent. Delegate to approver if under limit, escalator if over.",
    mcp_servers={"expense": policy_server},
    allowed_tools=["Agent", "mcp__expense__check_policy"],
    agents={"approver": approver, "escalator": escalator},
    setting_sources=[],
    permission_mode="default",
)
```

In this code, `CLAUDE_MODEL` is her variable for the model name, and `policy_server` is the in-process MCP server that provides the `check_policy` tool. The names `approver` and `escalator` refer to her two specialists, each written as an `AgentDefinition`. After delegating, the orchestrator gets the results back and stays in control of the conversation.